**Q: Would switching off streaming be a cheap trick to dodge paying for half-written replies when a Claude model declines midway?**

It wouldn't save you that cost. Under server-side fallback, the beta feature on the Claude API and Claude Models on Google Cloud (Anthropic managed) that retries a refused request on another model, an attempt that declines partway through its output is billed either way. A non-streaming response leaves that partial output out of what you receive, but the output is still charged at the prices of the model that wrote it.

So hiding the text changes what your application sees and leaves the charge in place. To check how much the declining model produced, look at its entry in `usage.iterations`, since the top-level `usage` covers only the attempt that produced the returned message.